# Practice questions: what a third-party Claude Desktop deployment can reach

Each question concerns a third-party (3P) deployment of Claude Desktop.

**1.** A plugin's remote MCP server matches both `allowedPluginMcpServers` and `deniedPluginMcpServers`. Does it connect in Chat?

*No.* The deny list, added in v2.16120.0 (2026-09-29), holds URL patterns, and a match stays blocked even when the allow list admits it. It covers Cowork, Chat and Code sessions.

**2.** The same server appears in a developer's Claude Code configuration file. Does it connect in a Code session?

*No.* In Code sessions the patterns also apply to servers from those files. With `deniedPluginMcpServers` unset or empty, it would block no server.

**3.** A URL in `managedMcpServers` redirects to a new host. What happens on v2.9939.2 (2026-09-24)?

*It reports a configuration error.* That release stopped following HTTP redirects for managed servers, including MCP servers from organization plugins. The administrator must enter the final address.

**4.** The configuration has the default `builtinBrowserDefaultDomainPolicy: "allow"`. A site that Anthropic's site-safety list flags for confirmation is added to `builtinBrowserAllowedDomains`. Does Claude stop asking?

*No.* That list applies under `"block"`. Version 2.9939.2 made Claude ask before each of its actions on a flagged site under `"allow"`. Under `"block"`, a listed site skips the confirmation.

**5.** Can either browser policy open a site that the site-safety list blocks?

*No.* Blocked sites stay blocked under both `"allow"` and `"block"`.